`"us"` and `"global"` are the values accepted by `inference_geo`, a setting in the `model` object of a Claude Managed Agents (beta) agent that pins the agent's inference geo. An agent without the setting has no pin, so each of its model requests follows whatever the workspace's default inference geo is at the time that request is served. Support depends on the model: setting `inference_geo` on a model that lacks it returns a 400 error.